A bootcamp instructor is updating her syllabus and asks which programming languages come up most when people use AI for software work. Anthropic's research on software development impact has figures on this, and the Claude Code ROI guide in the `anthropics/claude-code-monitoring-guide` repository cites them.

The research found that JavaScript/TypeScript dominated usage at 31% of queries. HTML/CSS followed at 28%, and Python came third at 14%. The top two groups were three percentage points apart, while Python's share was half that of HTML/CSS.

These percentages are shares of queries in Anthropic's research, so she should present them that way to her students. The study is at https://www.anthropic.com/research/impact-software-development.